A conversation can be longer than a newly chosen model is able to hold when that model's context window is smaller than the old one's. Anthropic's coding tool handles this by having the previous model summarize the conversation first. The changelog lists the behavior as an improvement to switching models, released in Claude Code 2.1.301.